**`BetaFallbackState`**

`BetaFallbackState` is the state object for the Claude SDKs' client-side refusal fallback middleware (beta). It holds the position of the fallback list entry that took over after a refusal, and requests that share the state start at that entry. Use one state for each conversation, or for any wider scope that should move together. In Python, create it and send requests inside its `with` block:

```python
state = BetaFallbackState()
with state:
    ...  # requests that share the state
```